More than 20 million potential cyberattacks, given as "20M+", were scanned by one AI cybersecurity startup in 2025 alone. The same company multiplied its customer base by more than 10x and its annual recurring revenue by 6x, both measured year-over-year. These numbers come from Anthropic's July 2026 article "How Outtake built a cyber investigator on Claude," and the startup they describe is Outtake, led by CEO Alex Dhillon.